**For contextual retrieval on a long document, why send the opening chunks and the preceding ones? A concrete example would help.**

Together, the two groups give Claude enough information to write a snippet situating a chunk. They let it understand how the document is structured and what the immediate context of the target chunk is, without overwhelming the prompt with the entire text. Take a document split into nine chunks, where chunk 9 is the one being contextualized. You could supply chunks 1, 2 and 3 from the start, plus chunks 7 and 8 just ahead of it, and leave out chunks 4 to 6. This approach is for documents too large to fit in Claude's context window.